Before employees can begin working in Claude Cowork, the fundamentals have to be in place. A rollout team that wants to work through those basics, and keep track of how far it has come, can use the setup checklist on Claude Academy. One detail matters when returning to it later: the checklist saves its progress in the browser where the work was done.